**Letting a researcher reach GitHub while the lead agent can't**

Keeping GitHub access with one subagent in Claude Managed Agents (beta) takes three Python SDK calls: create the researcher, create a lead that lists it, and open a session with the vault holding the GitHub credential. Amazon Bedrock doesn't accept the `multiagent_20261001` type used here. The separation comes from `mcp_servers` and the `mcp_toolset` tool appearing in the researcher's definition alone.

```python
research_agent = client.beta.agents.create(
    name="researcher",
    model="claude-haiku-5-5",
    mcp_servers=[{"type": "url", "name": "github", "url": "https://api.githubcopilot.com/mcp/"}],
    tools=[{"type": "mcp_toolset", "mcp_server_name": "github"}],
)
lead_agent = client.beta.agents.create(
    name="lead",
    model="claude-opus-5-6",
    tools=[{"type": "agent_toolset_20260401"}],
    multiagent={
        "type": "multiagent_20261001",
        "subagents": {
            "type": "enabled",
            "predefined_agents": [{"type": "agent", "id": research_agent.id}],
        },
    },
)
session = client.beta.sessions.create(
    agent=lead_agent.id,
    environment_id=environment.id,
    vault_ids=[vault.id],
)
```